**Q: How does Claude actually label its output as AI-made? One method or several?**

There are two, and they complement each other. The first is for text: supported Claude models embed a watermark in the text they generate. The second is for files: Claude attaches Content Credentials to generated files where that is supported. A Content Credential is signed provenance metadata that follows the open standard of the Coalition for Content Provenance and Authenticity (C2PA).

So a paragraph written by a supported Claude model carries an embedded watermark, while a PNG or JPEG that Claude generates carries C2PA metadata. Anthropic uses these techniques for content that Claude processes as well as content it generates. Some platforms or features may not support certain marking types.